SEP-2106 is a Model Context Protocol (MCP) proposal titled "Tools `inputSchema` & `outputSchema` Conform to JSON Schema 2020-12". It is a Standards Track proposal, was created on 2026-01-06, and has reached Final status. Having been finalized, it is kept as a historical record of the design as it was accepted. Protocol changes made after finalization do not appear in it, so anyone who needs the authoritative requirements for MCP tool schemas should read the current MCP specification and its changelog.